**Four mistaken beliefs about Claude API input token capacity**

**"Capping one workspace fixes everyone else's share."** A workspace limit restricts only that workspace within the organization. Take a model with an organization limit of 2,000,000 input tokens per minute and one workspace held to 1,500,000. The other workspaces get the 500,000 difference plus whatever the capped one leaves unused. That is 500,000 when it runs flat out, 1,000,000 when it draws 1,000,000, and 2,000,000 when it sends nothing.

**"Caching performance can't be seen in the Console."** It appears on the Claude Console's Usage page (platform.claude.com/spending/api-usage). The **Rate Limit - Input Tokens** chart includes the cache rate, meaning the share of input tokens read from the cache, as a percentage. That is the figure to watch when working on better caching rates.

**"The `anthropic-priority-*` headers describe all traffic."** They are for Priority Tier only. Three concern input: `anthropic-priority-input-tokens-limit`, `anthropic-priority-input-tokens-remaining` and `anthropic-priority-input-tokens-reset`. Three concern output: `anthropic-priority-output-tokens-limit`, `anthropic-priority-output-tokens-remaining` and `anthropic-priority-output-tokens-reset`. The two limit headers give the most Priority Tier tokens allowed within any rate limit period.

**"Priority Tier headers give exact counts and countdowns."** The two remaining headers are rounded to the nearest thousand tokens. The two reset headers contain an RFC 3339 time at which the Priority Tier limit is fully replenished, so a client that wants a countdown subtracts the current time from it.